# Questions and answers about `forceLoginMethod` in Claude Code

**What does the setting do?**
It restricts the kind of account people log in to Claude Code with, or directs them to a cloud gateway. The three values are `"claudeai"`, `"console"` and `"gateway"`. When it is unset, the default, developers pick for themselves.

```json
{
  "forceLoginMethod": "claudeai"
}
```

**Does `/login` in the terminal block other methods?**
Not necessarily. The terminal's interactive login screen, reached by `/login` or during first-run onboarding, can pre-select the method without enforcing it. The paths that apply the restriction are `claude setup-token`, `/install-github-app`, the Agent SDK, and the VS Code extension.

**We set `"console"`. Why can someone still reach the keyless Console sign-in?**
That value alone leaves the keyless sign-in reachable after a failed login. The value `"claudeai"` works differently: set in any settings file, it stops Claude Code offering the keyless sign-in in the sessions that file covers.

**A developer's API key stopped counting as a sign-in after we deployed `"gateway"`. Is that expected?**
Yes. Once a managed source on the machine sets `"gateway"`, Claude Code doesn't treat an API key, a leftover login, or a credential from `apiKeyHelper` (the setting that runs a command to produce a credential) as a sign-in.

**Must every session then sign in through the gateway?**
Two kinds are exempt. One is a session where the person selects a cloud provider with `CLAUDE_CODE_USE_BEDROCK` or a similar environment variable. The other is a session whose host app supplies the provider, for example Claude Desktop on 3P.